**Where's the separate setting for the speech language in Claude Code? I can only find the one for Claude's replies.**

You've already found it. Voice dictation in Claude Code reads the same `language` setting that determines the language of Claude's responses. When `language` is empty, dictation defaults to English.

The Claude Code VS Code extension adds one step to that order. If `language` is empty there, dictation next uses VS Code's own `accessibility.voice.speechLanguage` setting, and defaults to English only after that. So in the extension the sequence is Claude Code's `language`, then `accessibility.voice.speechLanguage`, then English. Keep in mind that changing `language` to dictate in another language also controls the language Claude replies in.